**The Accessfy Accessibility Checker plugin and its parts**

Accessfy Accessibility Checker – WCAG 2.2 is a plugin in the Claude marketplace, and its listing gives accessfy.ai as the site. According to that listing, the plugin uses Accessfy to check web pages, HTML and Word/PDF documents for accessibility problems under WCAG 2.2, the accessibility guidelines named in its title. A user can see the score by POUR principle and by standard, fix findings (the problems a check turns up) in their own code, simulate a screen reader and get reports.

Several parts come with the plugin. The Accessfy component runs on the user's computer. Five slash commands are included: `/audit`, `/doc`, `/fix`, `/report` and `/sr`. PostToolUse runs after a tool call. Two more components, `accessfy-audit` and `accessfy-auditor`, have similar names and different descriptions.

The first of these, `accessfy-audit`, is described through a range of tasks. With the Accessfy tools it checks web pages, HTML, Word/PDF documents and PDF forms for WCAG 2.2 problems. It also gets proof for a finding, simulates a screen reader, saves reports and fixes problems.

The second, `accessfy-auditor`, is described as a process. It runs a full check-and-fix loop with Accessfy on a page and that page's source code, in four steps: it checks the page, reads the evidence, fixes the code and then checks again.